**Q: `thread.send()` raised an error. Safe to send the same message again?**

Check first. When `send()` or `stream()` fails on a message thread (beta) in the Anthropic Python SDK, compare the length of `thread.messages` with its length before the call. If it grew, the thread kept your message, and sending it again would repeat it, so retry with `send()` and no messages. If it didn't grow, make the same call again.

```python
message = {"role": "user", "content": "It's been two weeks."}
before = len(thread.messages)
try:
    reply = thread.send(message)
except Exception:
    if len(thread.messages) > before:
        reply = thread.send()
    else:
        reply = thread.send(message)
```

A retry can resend the whole history, so pass strings and lists, not open files, generators or paths that change.